**My team drafted eight objectives for the quarter, and several key results are things like "ship the new onboarding flow." I assume Anthropic's product-management plugin would be fine with that?**

It would object on both counts. The plugin's metrics-review skill warns against having too many OKRs (Objectives and Key Results) and says that 2-3 objectives, each with 2-4 Key Results, is plenty, so eight is well beyond its guidance. Shipping an onboarding flow is also an output, and the skill says Key Results should measure outcomes instead. By outcomes it means user behavior and business results; by outputs it means features shipped or tasks completed. Following that advice, you would cut the list to two or three objectives and rewrite each Key Result around the change in user behavior or business results you expect.